**Telling "sign in again" from "the server is down"**

Yusuf is the only IT administrator at a small architecture firm. His health-check script searches error text for words like "refused" to work out why the firm's MCP (Model Context Protocol) server check failed, and it often guesses wrong.

The MCP Inspector CLI maps every non-zero exit to a stable failure class and writes a single JSON error line to stderr. His script can save stderr to a file and switch on the exit code. Code `3` means authentication failed or is required, and code `4` means the server is unreachable. For anything else, `jq` prints the error object.

```bash
if out=$(mcp-inspector --cli "$URL" --transport http --method tools/list 2>err.json); then
  echo "$out"
else
  case $? in
    3) echo "needs auth: run the web inspector once to sign in" ;;
    4) echo "server unreachable" ;;
    *) jq .error < err.json ;;
  esac
fi
```